# Worked example: a past-due gap on an unverified rule

Suppose counsel asks for a status report on 2026-06-11 and the gap-surfacer skill, from the regulatory-legal plugin in Anthropic's claude-for-legal repository, finds this entry (some fields omitted) in `~/.claude/plugins/config/claude-for-legal/regulatory-legal/gap-tracker.yaml`:

```yaml
gaps:
  - id: GAP-001
    gap_type: "partial"
    opened: 2026-03-01
    due: 2026-06-01
    status_verified: false
    status: "open"
    notified: false
    resolution: ""
```

The due date passed ten days ago, yet the skill tells Claude not to mark the gap 🔴 Overdue. That label means "we missed a binding deadline," and `status_verified: false` shows that the upstream policy-diff skill could not confirm the rule is in force, so the deadline may not bind. The same treatment would apply if the rule were more than 12 months old, or past its applicability date, with no confirmation that it is current.

Claude is instead directed to label the item 🟡 "Review needed" and attach the note: "If this rule is in force as published, this would be overdue by [N] days. Verify rule status before escalating." Here N is 10.

Next, the item is routed to `watch` rather than to the overdue or due-soon buckets. Ordinarily `watch` holds forward-looking items, such as an advance notice of proposed rulemaking (ANPR), a request for information (RFI) or a proposed rule not yet final, which carry no compliance obligation today. A `watch` entry's `due` is a revisit date, it receives no auto-reminder, and it is re-evaluated at that date or when a notice of proposed rulemaking (NPRM) drops. For GAP-001, that revisit cadence forces a check of the rule's status before the item can reappear as a compliance gap.